**What Anthropic checks your registered CA against**

Registering a CA in the Claude Console gives Anthropic something to verify your side of an MCP tunnel with. In the manual Docker Compose install of MCP tunnels on Claude Platform (research preview), the proxy speaks plain WebSocket on `:8080`, so the verified handshake is not on that outer listener. It runs within the WebSocket stream, where the proxy uses your server certificate. This nested handshake is called inner TLS.